**Q: I removed `temperature` from our requests for the move to Claude Haiku 5.5. Are `top_p` and `top_k` safe to leave in?**

No, take those out as well. The October 7, 2026 release notes warned that code written for Claude Haiku 4.5 can break on Claude Haiku 5.5, and they named all three sampling parameters: `temperature`, `top_p`, and `top_k` can each return a 400 error. Two more patterns carried the same warning. One is assistant message prefill, where your request supplies the start of Claude's reply. The other is manual extended thinking with `budget_tokens`. Any one of these can trigger the error alone, so fixing a single parameter may leave the request failing on `claude-haiku-5-5`.